Sentence-level splitting happens automatically for two of the three document types accepted by citations on the Claude API: plain text, and PDFs after their text is extracted. Content blocks that must reach Claude as citable units exactly as you defined them, with no additional splitting by the API, belong in the third type, the custom content document.